Anthropic's webinar "Best Practices for Government: Cyber Defense and Incident Response with Claude," set for January 27, 2027, comes with a stated rationale. According to Anthropic's description, cyber incidents are on the rise and defenders need to move faster than ever. The description adds that security teams are already stretched, and that specialist work like malware analysis takes time those teams don't always have.